Hana handles releases for a mobile game's servers. Each rollout differs in two values, the target environment and the version number, and she wants one saved Claude Code prompt that accepts both on the command line.

Positional arguments solve this. In a Claude Code slash command, the body refers to the first argument as `$1`, the second as `$2`, and so on. The `argument-hint` frontmatter field names the expected arguments in square brackets. The deployment example in the command-development skill of the plugin-dev plugin (anthropics/claude-plugins-official), stored at `.claude/commands/deploy.md`, begins like this:

```markdown
---
description: Deploy to specified environment
argument-hint: [environment] [version]
allowed-tools: Bash(kubectl:*), Read
---

Deploy to $1 environment using version $2
```

Its usage line is:

```
> /deploy staging v1.2.3
```

Here `$1` is `staging` and `$2` is `v1.2.3`, matching the order in the hint.